`AnthropicFullAccess` is an IAM policy that includes the permission needed to set up storage for Enterprise Frontier Safeguards (EFS, in beta) on Claude Platform on AWS. The IAM principal that you sign in with must have this permission. If you write a policy of your own instead, allow the required `aws-external-anthropic` actions, such as `RegisterAccountExternalStorage` for connecting a storage destination, on `Resource: "*"`.